**Missing conversations after returning to MDM**

*Help! We switched Claude Desktop from the Enterprise Admin Console back to our MDM profile, and users say their recent chats are gone. Did the switch delete them?*

Nothing was deleted by the switch. Conversations created under the admin console's configuration stay on the device after it moves to a managed profile (a macOS configuration profile, Windows registry policy, or Linux managed settings file). They just don't appear in the app's history while Claude Desktop runs under the profile. Users can import those conversations if you allow it: set `claudeAiImport` in the profile with `enabled` set to `true`.